**Q: Can Claude build training courses in Oneteam, or edit them?**

It can do both through the Oneteam connector, which gives Claude access to a user's Oneteam Employee Experience Platform. Under what Oneteam calls academy and onboarding, Claude can create academy courses containing content modules and quiz modules. Existing material can be changed too, since the connector lets Claude update modules and screens. A third ability is translation: Claude can translate a course into other languages. The tools for this work include `create_academy_course`, `update_course_module` and `translate_course`, and each operates on one organisation that the user belongs to.